For medical coders and billers, the CMS Coverage connector in Claude provides access to Medicare Part B billing articles. These articles contain CPT/HCPCS codes, ICD-10 diagnosis codes, modifiers and documentation requirements, the details needed to submit clean claims and avoid denials. A coder could type, "What modifiers are required for billing wheelchair accessories in Texas?" Another sample prompt is "What are the covered ICD-10 codes for diabetes self-management training?"